**Forty samples per setting: what the advisor cap test measured**

With 40 samples in each configuration, Anthropic's hard reasoning benchmark showed accuracy differences no larger than noise, which is a reason to test on your own workload. The length differences were large. Uncapped advice averaged ~4,200 to 5,900 tokens. A 2048 cap brought that to ~630 to 840 with ~0% of calls truncated, and a 1024 cap to ~370 to 480, roughly 10x less, with ~10% truncated. The variable under test was `max_tokens` on the advisor tool (`advisor_20260301`), the beta Messages API tool through which an executor model consults a stronger model.